`gh can't read a pull request from this checkout` and `Claude can't see checks or comments on` are messages that Claude Code's `/ship` command can print for a self-hosted GitLab or Bitbucket server, meaning one that your company runs itself. Either message can mean that Claude Code isn't yet able to use that server's web API. To fix it, set up your server for Claude Code, and do that from a terminal.